A real estate firm's agent updates thousands of listings purely through tools on an MCP server. Partway through, the turn ends with `tool_use_limit_reached_error`, and the developer hunts for a setting to raise the ceiling.

That ceiling can't be changed in self-hosted Claude Managed Agents. One of the error's two causes is the session's primary thread reaching 500 replies in a row that called tools, with no answer from a worker or client between them. A worker is the process that runs tools such as `bash`. An agent that calls only MCP tools is a typical way to reach the limit.

To carry on, send a `user.message`. If the client does so automatically, set a session budget as well, because otherwise the session can spend an unlimited amount.